Two requests land on a freelancer's desk in the same week. A wedding-planning agency wants "an assistant for whatever comes up", and a garden-centre chain wants a weekly roundup of competitors' published seed prices. The freelancer is tempted to give both internet access, just in case.

With Claude Managed Agents, internet access comes from two tools in the agent toolset, `web_fetch` and `web_search`, each with an `enabled` setting. The rule is to set `enabled` to true only when the job, as described, needs the web. The price roundup qualifies, because reading outside pages is the task itself. The agency's open-ended helper does not, so both tools stay off, and the freelancer tells the agency how to switch them on later. In the Java SDK's beta classes, that means changing `enabled(false)` to `enabled(true)` on `BetaManagedAgentsWebFetchToolConfigParams` or `BetaManagedAgentsWebSearchToolConfigParams`.